Joaquín maintains his team's Claude Code plugins in a GitHub repository and keeps tested work on a branch called `stable`. He wants the support engineers to follow that branch, and he has been considering a second repository just for releases.

A second repository isn't needed, because a Claude Code plugin marketplace can be pinned to a ref, meaning a branch or a tag. Users append `#<ref>` to the source when they add the marketplace in a Claude Code session:

```
/plugin marketplace add your-org/your-marketplace#stable
```

Here `stable` is the branch, and a tag name goes in the same position. The suffix applies to marketplaces added from GitHub and to those added by a git URL. Joaquín sends the support engineers the command with `#stable` already attached.